Tidy separation appealed to Anjali, who runs a menu-translation service for food trucks. The trucks are already served through the Claude API, and Claude Models on Google Cloud (Google managed) is being added. Her sketch had a brand-new Anthropic organization for the Google side, with the trucks registered there a second time.

That design gives each truck two identities. User profiles, which attribute requests to an end customer by ID, should all be created in the Claude API organization that already serves the trucks. Each truck then has one profile and one ID across the Claude API and the Google-managed platform, and the same holds for Amazon Bedrock and Microsoft Foundry.

Two placements are wrong. One is a new organization for each platform, as in the sketch. The other is a separate organization kept for the company's own usage, such as the one Anjali's staff use for internal tools.